A media agency maintains client projects in Java, PHP, Ruby and Rust, and each one will call Claude through the agency's AWS account. The lead developer wants a single setup note listing the dependencies.

The client SDK supports Claude in Amazon Bedrock (the Messages API on the `bedrock-mantle` endpoint) in all four languages, and each setup involves two dependencies. Java needs the main library and the Bedrock library, through Gradle or Maven. The Gradle form is:

```kotlin
implementation("com.anthropic:anthropic-java:3.27.0")
implementation("com.anthropic:anthropic-java-bedrock:3.27.0")
```

The other languages install from the command line:

```bash
# PHP
composer require anthropic-ai/sdk aws/aws-sdk-php

# Ruby
bundle add anthropic
bundle add aws-sdk-core

# Rust
cargo add anthropic --features bedrock
cargo add tokio --features macros,rt-multi-thread
```

PHP and Ruby pair the Anthropic SDK with an AWS library. Rust enables the `bedrock` feature and adds `tokio`.